**Q: First time using Claude.ai for a class presentation. Which files do I need to give it, and how do I get them into the chat?**

Three kinds of material are required when Claude turns research into a presentation: the research paper, any research data files (if the data is separate from the paper), and the assignment rubric. There are two ways to upload them. Click the (+) button in the chat bar and browse through your files, or drag the files and drop them into the chat box area. Either method works, so use whichever is more convenient. Alongside the files, describe your time limit, audience and number of presenters in the prompt.